**Q: Why is nearly everything under `group` null in my Claude usage rows? `workspace_id`, `actor`, `api_key_id`, all empty. Permissions problem?**

Check what you grouped by first. In the beta Usage and Cost Analytics API, each usage row's `group` object lists every dimension, and a dimension is `null` unless you name it in `group_by`. With `group_by=["model"]`, only `model` carries a value.

The full field list is `product`, `model`, `context_window`, `inference_geo`, `speed`, `slack_channel_id`, `claude_tag_category`, `claude_tag_user_id`, `rbac_group_id`, `workspace_id`, `service_tier`, `user_profile_id`, `agent_id`, `environment_id`, `deployment_id`, `session_id`, `actor`, `actor_type` and `api_key_id`.

You can group by up to five dimensions per request. Even a grouped dimension is `null` on rows that have no value for it, such as `model` on code execution usage.